Two days, about one week, two weeks, or no set target: the expected wait for a Cyber Verification Program (CVP) decision from Anthropic depends on what was requested. The two-day target belongs to Defense Access. About one week applies to registering a managed service or constrained product for customers. Two weeks is the target for Red Team Access, which high demand is currently stretching. The longest review, an in-depth look at every organization done in collaboration with the US government and with no set target, is for Specialized Access.